**`` !`command` `` lines in skills**

A `` !`command` `` line injects dynamic context into an Agent Skill, which is a `SKILL.md` file of instructions for Claude. The line runs before Claude sees the skill content. Skills in Claude Code and skills in Claude Agent SDK sessions can both use this form, because the authoring guidance in the Claude Code skills guide applies to SDK sessions. The syntax is an exclamation mark followed by the command in backticks:

```markdown
!`command`
```